A batch job for a museum's catalog sends follow-up instructions to an agent session one at a time, sleeping ten minutes between them. The developer notices that the same work costs less when he runs the steps in quick succession by hand.

Prompt caching can account for this. In Claude Managed Agents sessions (beta on the Claude API and Claude Platform on AWS), cache entries have a 5-minute TTL (time to live) by default. Back-to-back turns within that window benefit from cache reads, which reduce per-token cost. A ten-minute pause falls outside the default window.

He can shorten the gap so that consecutive turns land within five minutes. To check the effect, he fetches the session after it goes idle and compares `usage.cache_read_input_tokens`, the tokens read from the cache, with `usage.input_tokens`, the uncached input tokens.